At a company that writes product descriptions for hardware stores, a developer needs to set encryption keys and buckets for Claude Models on Google Cloud (Google managed). She asks her admin which Claude Console switch would let the Console Admin API key do it.

No switch does. A Console Admin API key belongs to no user or service account, so it can't send either `data_controls` request:

```
POST /v1/organizations/providers/google/projects/{project_number}/data_controls
POST /v1/user_profiles/{user_profile_id}/providers/google/data_controls
```

An access token works. The project request takes one with the `org:admin` scope, while the user profile request needs `user:developer` or `workspace:developer` instead. If her tool accepts nothing but API keys, an admin can turn on **Allow API keys to perform sensitive actions**, and she can then use a personal key or service account key scoped to the organization. Anyone who finds a leaked key also benefits from that exception.